Sixty lines of Python in a crossword-puzzle generator's repository do one chore: swap GitHub's login token for Claude API access, remember the result, and watch the clock. The author wonders whether any of it is needed.

The Anthropic SDK does this work as part of Workload Identity Federation (WIF), the exchange of a GitHub-issued JWT for a short-lived Anthropic access token. The GitHub Actions job sets `ANTHROPIC_FEDERATION_RULE_ID`, `ANTHROPIC_ORGANIZATION_ID`, `ANTHROPIC_SERVICE_ACCOUNT_ID`, `ANTHROPIC_IDENTITY_TOKEN_FILE` and `ANTHROPIC_WORKSPACE_ID` (required when the rule covers multiple workspaces), and writes the JWT to that file. The script then creates a client without credentials:

```python
import anthropic

client = anthropic.Anthropic()

message = client.messages.create(
    model="claude-opus-5-6",
    max_tokens=1024,
    messages=[{"role": "user", "content": "Write a clue for OTTER."}],
)
print(next(block.text for block in message.content if block.type == "text"))
```

The client reads the file and exchanges the JWT on the first request. It caches the access token and refreshes it automatically before expiry.